**I'm new to Claude Cowork. I have a postmortem template, a runbook, some log dumps and a few screenshots scattered around. How do I hand these over, and where does the result end up?**

Set a working folder. Drag the files you'll use (the postmortem template, the runbook, any log exports or graph screenshots) into one folder and point Claude at it. An incident folder might look like this:

```
Incidents / 2026-04-22-checkout-5xx
  postmortem-template.md
  checkout-service-logs.txt
  error-rate-graph.png
```

The folder serves as both input and output. Claude reads the template from there, and it writes three things back to the same place: the postmortem draft, the timeline, and the action-item tracker.